Reading the content first is the wrong order for a Claude Mythos 5.2 response, because the request may have been declined. A client for `claude-mythos-5-2` should begin with the fields that describe why the response stopped. It tests whether `stop_reason` equals `"refusal"`, and if so it reads the refusal's category from `stop_details.category` before it touches any response content.